Farah coordinates releases, and her teammates post requests in a chat app. She copies each message into her Claude Code session by hand and wishes the messages could arrive there directly.

The feature that fits is a channel, which lets an outside system such as a chat app send messages into a Claude Code session. A plugin packages a channel in two parts: one of the plugin's MCP servers, and an entry under the `channels` key of `.claude-plugin/plugin.json` that binds to that server.

```json
"channels": [
  { "server": "telegram" }
]
```

The `server` value must match a key in the manifest's `mcpServers`. A `channels` entry can also prompt for its own configuration through a `userConfig` block, so Farah's plugin can ask each user for a value such as a bot token.